# The policy helper in Claude Code: path and timeout

Managed settings are the Claude Code settings that an organization deploys. Instead of a static file, an administrator can set `policyHelper`, which runs an executable that computes those settings at startup. The object has three fields: `path`, `timeoutMs` and `refreshIntervalMs`. All three have Managed scope, and Claude Code reads them from the macOS plist, the Windows HKLM registry, or the managed settings file, wherever it reads `policyHelper` itself.

The `path` field names the executable. It has no default, and it is required whenever `policyHelper` is set. The smallest valid configuration in `managed-settings.json` is therefore:

```json
{
  "policyHelper": {
    "path": "/usr/local/bin/claude-policy"
  }
}
```

The value is a string holding an absolute path in normalized form, which means it contains no `.` or `..` segments. Windows adds two conditions: the path must be a drive-letter or UNC path, and it must end in `.exe`. A path that breaks any of these rules makes the helper run fail.

The `timeoutMs` field limits how long Claude Code waits before it treats the run as failed. It is an integer number of milliseconds, at least `1000`, and it defaults to `10000`. The configuration above omits it, so the helper has ten seconds. A helper still running at the limit fails in the same way as one that exits with a non-zero code. When the failing run is the startup run, Claude Code prints the reason and refuses to start.